**`tool.check` pins its question**

`tool.check`, the Claude Code event on which hooks give a permission verdict for a tool call, pins the question it asks: `tool`, `input` and `tool_use_id`. No hook can therefore have the permission rules evaluated on one command while another command runs. Rewriting a call belongs to a different event, `tool.call`, which runs before `tool.check` and before the sec-default mod's holding of deny rules there.